Oyelaran, a Python developer, wrote one pattern to keep Claude Code's sandboxed commands away from every `.env` secrets file under his home directory. The next day, sandboxed test runs in an older project couldn't read their packages. That project keeps its virtual environment in a folder that is also named `.env`.

His rule is a wildcard entry in `sandbox.filesystem.denyRead`, the list of paths that sandboxed commands are blocked from reading:

```json
{
  "sandbox": {
    "filesystem": {
      "denyRead": ["~/**/.env"]
    }
  }
}
```

When such a wildcard matches a directory, Claude Code blocks reads of that directory's contents too, so the files inside his `.env` folder became unreadable. Listing the project in `sandbox.filesystem.allowRead` wouldn't help, since a wildcard `denyRead` entry stays blocked inside a broader allowed directory. Renaming the folder so that the pattern no longer matches it solves the problem.